**OAuth client registration for remote MCP servers in Claude Code**

OAuth client registration with remote MCP (Model Context Protocol) servers was deferred in Claude Code 2.1.265, released on September 8, 2026. The improvement concerned remote servers that need sign-in. Claude Code no longer registers an OAuth client with such a server ahead of time, and the registration waits until the user actually authenticates.